**`evaluated_permission` set to `ask`**

`evaluated_permission` is a field on tool call events in Claude Managed Agents (beta). Java and PHP spell it `evaluatedPermission`, and C# and Go spell it `EvaluatedPermission`. In a session with async tools, the value `ask` on an `agent.tool_use`, `agent.mcp_tool_use`, or `agent.custom_tool_use` event means that the call needs a decision from the client. The client reviews the call, keeps reading the event stream, and sends a `user.tool_confirmation` event with its decision.